**I figured I'd have to copy ingredients from Claude into my iPhone grocery list by hand. Is that right?**

No, Claude for iOS can add shopping or to-do items directly to an existing list in your Reminders app. Claude pulls the ingredients out of the recipe, reorganizes them as a shopping list, and saves the items to your phone.

A prompt like this one covers the whole errand: "I'm making this recipe this week. Create a shopping list with all the ingredients I need, organized by store section, and add the items to my grocery list in my Reminders app. Then, add a reminder to go to the grocery store after work."